**Case notes: Asana AI from an executive's point of view**

Several claims in Anthropic's customer story on Asana, a work management platform, concern leaders and the information that reaches them. Asana AI is the company's Claude-powered offering.

**The feature.** Smart status is an Asana AI feature that uses Claude to draft status updates automatically. The drafts identify three kinds of item: risks, roadblocks and open questions. They can span projects, portfolios and goals. The story names automated status updates, alongside intelligent summaries and personalized insights, as features that keep teams aligned and accountable, and says that they enable leaders to make data-driven decisions faster.

**The reported result.** For executives, the story reports that the AI features helped reduce decision-making time. For users more broadly, it reports increased goal clarity and productivity. These results are stated in words, without figures attached to them.

**A customer example.** A global media and entertainment company, left unnamed, turned to Asana to streamline its workflows for roadmapping and planning projects. One of its reported improvements reached the top of the organization, in the form of better C-Suite escalations. The other two concerned how work moves between people and projects: handoffs became smoother, and requests were routed automatically to the right projects and processes. The story credits these gains to Asana as a whole and does not tie them to Smart status or any other single feature.